The `model` value on a Claude Managed Agents (beta) agent has two accepted forms, and CreateAgent requires one of them. The first is a bare string holding the model ID. The second is an object shaped `{id, speed?, effort?, inference_geo?}`, in which `id` names the model and the three keys marked with `?` are optional.

Bare string:

```json
{ "name": "helper", "model": "claude-opus-5-6" }
```

Object:

```json
{ "name": "helper", "model": { "id": "claude-opus-5-6" } }
```